Halfway through a five-step setup wizard, customers of a patch-management assistant disappear. Step three sends them to an Anthropic page to connect their organization, and few ever reach step four.

The page is Anthropic's Verification Portal at `portal.anthropic.com`, opened through an enrollment link that the platform creates for the customer's user profile, the record that identifies that customer's Claude traffic. Once the customer selects **Link profile**, the portal confirms with **Profile linked** and keeps them there, where they can view and apply for programs. It never redirects them to the product, and Anthropic doesn't tell the platform that the link was made.

The fix is in the wizard's own text. Step three should say, before the customer leaves, something like: "When you have finished in the Verification Portal, come back here to continue."